**Can Claude Sonnet 5.6 advise Claude Opus 5.5?**

No. In the Claude API's advisor tool (beta), a `claude-sonnet-5-6` advisor is invalid for a `claude-opus-5-5` executor, although a `claude-sonnet-5-6` executor may use it to advise itself. Apart from that exception, both executors draw on the same nine advisors: `claude-opus-5`, `claude-opus-5-5`, `claude-opus-5-6`, `claude-fable-5`, `claude-fable-5-1`, `claude-fable-5-2`, `claude-mythos-5`, `claude-mythos-5-1` and `claude-mythos-5-2`. The advisor goes in the tool definition's `model`, the executor in the request's top-level `model`. The same nine serve `claude-opus-5-6`, `claude-opus-5`, `claude-fable-5` and `claude-mythos-5` executors.